**Authorization decisions, extra claims and `jti` in Claude Tag grants**

An authorization server connected to Claude Tag is the party that decides what an agent, Claude's identity in one Slack channel, may do before it issues an access token. One possible input is the agent ID at the end of the identity token's `sub` claim. Tokens may also carry additional opaque claims, and the server should ignore any it doesn't recognize. Every grant comes with a fresh identity token that has a new `jti`, which means the server is free to reject a `jti` it has already seen.